A number typed directly into a formula is treated as a finding:

```
=A1*1.05
```

Here the `1.05` belongs in a referenced cell. The same pass hunts for a `SUM` or `AVERAGE` that skips its first or last row, a formula that differs from the pattern of adjacent cells in its row or column, and the error values `#REF!`, `#VALUE!`, `#N/A`, `#DIV/0!` and `#NAME?`. These formula-level checks apply whatever scope is chosen in `audit-xls`, a skill of the earnings-reviewer plugin in Anthropic's anthropics/financial-services repository.